A colleague's snippet names the model `claude-opus-4-6`, and the developer of a fleet-maintenance log summarizer is about to paste it into a service that calls Amazon Bedrock. The snippet was written for the Claude API, and Bedrock names the model differently.

On Amazon Bedrock, Claude Opus 4.6 has a Bedrock-style model ID:

```
global.anthropic.claude-opus-4-6-v1
```

The model is served on the `bedrock-runtime` endpoint, and the summarizer can reach it through either the InvokeModel API or the Converse API.

The short ID in the colleague's snippet is valid elsewhere: on the Claude API, Microsoft Foundry, both Google Cloud offerings (Google managed and Anthropic managed), and Claude Platform on AWS. Among the six platforms offering Claude Opus 4.6, only Amazon Bedrock uses the longer form.